Restarting after a full disk requires a prepared terminal in self-hosted Claude Managed Agents on Docker Compose. A custom project name goes in the exported variable `COMPOSE_PROJECT_NAME`. If extra Compose files are in use, name them all, `docker-compose.yml` and any `docker-compose.override.yml` included, as in `export COMPOSE_FILE=docker-compose.yml:docker-compose.egress.yml`. Values in your shell can also reach the server through Compose and get used for its model calls. To prevent that, clear three variables:

```bash
unset ANTHROPIC_BASE_URL ANTHROPIC_API_KEY ANTHROPIC_AUTH_TOKEN
```